Getting fixes and improvements to Claude Desktop sooner, through more frequent builds, is the purpose of an option that Anthropic announced on November 17, 2026. The cost is dependability, since Anthropic says these builds can be less reliable. The changelog entry compares their timing with Stable, the other release channel (a stream of app builds), and names the new opt-in channel Latest.